# Lecture notes: thinking blocks and compaction in the Claude API

**Setting.** Compaction substitutes a summary for a conversation's older turns. "Kept turns" are recent turns that still reach Claude word for word afterward. These notes concern models with preserved thinking, and ask whether the thinking blocks inside kept turns survive.

**1. Text is the easy part.** All three approaches can keep recent turns verbatim: compaction on demand (beta, triggered by your request), compaction at a token threshold (beta, triggered by the API), and a summarizer written in your own code. The threshold kind does it by pausing after compaction so that you can reinsert the turns.

**2. Thinking is where they diverge**, on models with preserved thinking:

| Approach | Kept turns retain their thinking? |
| --- | --- |
| On demand | Yes, but only under specific conditions |
| Token threshold | No |
| Own summarizer | No, it fails the prefix check |

**3. Handling the threshold case.** There are two remedies for reinserted turns. Remove the thinking yourself before reinserting, or have the API discard it:

```text
prefix_mismatch_behavior: "drop_block"
```

**4. Consequence for homemade summarizers.** Such a summarizer returns its summary to the conversation as a message of your own. It is the right pick when you already run one and it replaces the entire history with the summary. In that design no turns are kept, so no kept thinking is left to fail the check.

**5. When on-demand users can skip the topic.** The conditions for valid thinking matter if the application sends thinking blocks back, the model has preserved thinking, and the application keeps recent turns or compacts in the background (requesting the summary while work continues). If any of these three is false, there is nothing to study here.